Sending stays in the user's hands when Claude on iOS helps with a text or an email. After a request such as "Draft an email to my manager explaining that I'll be late to the morning meeting due to a doctor's appointment," Claude writes the draft and previews it in the chat. The person checks the pre-filled content in Mail or Messages, edits it if necessary, and sends it in the usual way. The step that moves the draft out of the chat and into those apps is a tap on the message card.